A café owner wants her menu presentation to feel like roasted coffee and old wood, and after looking through the ready-made options she finds that none of them fits.

Anthropic's theme-factory skill, in the anthropics/skills repository, covers this case. When none of its existing themes works for an artifact, it tells Claude to create a custom theme similar to the 10 pre-set ones. Claude uses any basic description she provides to choose appropriate colors and fonts, and gives the theme a similar name that describes what the font and color combination represents, in the manner of Golden Hour or Desert Rose. Before applying it, Claude is to show her the new theme for review and verification. After that, it applies the theme the same way as a pre-set one, consistently across the slides.